The developer of a fitness-coaching app reasons that a reminder such as "avoid knee-heavy exercises" belongs right under the summary, where it reads like a heading. He inserts it there, ahead of the recent turns, and the thinking from claude-sonnet-5-5 in all of those turns becomes invalid.

This is how Claude API compaction (beta, header `compact-2026-09-04`) behaves on models with preserved thinking, which check thinking blocks against the conversation that produced them. A `role: "system"` message placed before the kept turns, the turns following the compaction block, invalidates every kept thinking block after it. Placing it between two kept turns has the same effect on each block that comes later.

He moves the reminder to the end. The request now runs: compaction block, kept turns unchanged, the new `user` message, and then the system message with the reminder.